An analyst at an online course company finds that the purchases reported for her Quora campaigns do not match the company's own sales records. She suspects that some sales are counted twice or credited to the wrong event. The Quora Ads Optimizer plugin by Automations.app, available in the Claude marketplace, includes a skill named `quora-ads-conversion-measurement` for reviewing this kind of setup. It reviews Quora Pixel and CAPI measurement, along with event mapping, deduplication, consent and conversion attribution. Two of those items line up with her suspicions: deduplication concerns the removal of double counts, and event mapping concerns which action is recorded as which event. Conversion attribution, also within the review, concerns how a sale is credited to advertising.